**Q: Wouldn't it be cleaner to build one reusable `send-email` action for the email-agent demo in anthropics/claude-agent-sdk-demos, and let the parameters handle everything else?**

The demo's v2 actions design recommends the opposite. An action template is a TypeScript file that defines a one-click operation the chat agent can offer as a button, and templates are meant to be user-specific. Each one should be tailored to the user's own workflows, vendors, customers and processes.

So instead of a generic `send-email`, you would create something like `send-payment-reminder-to-acme`, a template whose whole job is sending a payment reminder to ACME Corp. Parameters still exist, but they fill in the details of that particular job, such as the invoice number, amount, due date and days past due.